Getting a community legal skill into use with the Legal Builder Hub plugin, from Anthropic's `claude-for-legal` repository, involves a search and an install. Installation passes through an allowlist gate, a fetch, a display of the raw `SKILL.md`, a trust check and QA before the skill is finally installed. The first command below searches the watched registries, and the second carries out the install:

```
/legal-builder-hub:registry-browser [query]
/legal-builder-hub:skill-installer [skill]
```